**A name clash in an IT asset tracker**

For a school district's help desk, a developer wrote a custom tool that looks up a laptop by its asset tag and named it `computer`. Now the same assistant should also operate a desktop through the Claude API, with Claude Opus 5.5.

Desktop control comes from the computer use toolset, declared as `{"type": "computer_toolset_20260801"}`. That entry can't share a request with any other tool named `computer`, so the lookup tool needs a new name, such as `lookup_laptop`. The same restriction covers the earlier version: `computer_20251124` and `computer_toolset_20260801` can't be declared together, not even as a fallback during a migration. Each request carries one of them. On the Claude API, Claude Opus 5.5 takes only the toolset and returns a 400 error for earlier versions, while Claude Opus 4.7 supports only `computer_20251124`.